An administrator at a marketing agency posts a morning count of the cloud Cowork sessions that people worked in yesterday. Filtering by creation date misses older sessions that someone picked up again.

What she needs is transcript activity, and the Compliance API can filter on it. She calls `GET /v1/compliance/apps/sessions/remote`, which lists remote sessions (Cowork sessions running in Anthropic-managed cloud environments), with `order_by=updated_at` plus either `updated_at.gte` (at or after a time) or `updated_at.gt` (after it), in RFC 3339 format:

```http
GET /v1/compliance/apps/sessions/remote?order_by=updated_at&updated_at.gte=<yesterday at midnight, RFC 3339>
```

Both filters require `order_by=updated_at`. The time must be within the last 30 days on the first page, the filter must be repeated on every page, and only `organization_ids[]` may accompany it. The boundary is loose: sessions with activity shortly before the given time can also appear.